Two questions decide whether a company can pull its members' Claude Academy course records (their activity in Anthropic's courses on using Claude) over the Admin API. Is it a Claude Enterprise organization, and is HIPAA readiness turned off? If both answers are yes, the remaining requirement is a credential: an Enterprise Admin API key holding the `read:academy` scope. With that key, the organization can call the Claude Academy enrollments endpoint.